Lin operates an LLM gateway for an engineering consultancy. She tries to match her gateway's logs, which store the `request-id` response header, against the traces from Claude in Excel, and no rows join.

The mismatch comes from what the attribute holds. The Claude for M365 add-in can send traces to a custom OpenTelemetry collector, for Claude Enterprise organizations and for direct-provider deployments on Amazon Bedrock, Google Cloud Vertex AI, Microsoft Foundry, or an LLM gateway. Each model call of the main conversation has an `agent.stream` span with a `request_id` attribute. Despite the similar name, `request_id` is the `id` field of the message the provider returned for that call, not the `request-id` header.

Lin should compare it with the returned message's `id`. Failed calls need different handling, because `request_id` is absent when the call fails.